A sales engineer in a hurry tells Claude to "just update the old model" rather than create another file for a slightly longer housing.

Under the rfq-to-quote skill of the Claude for Manufacturing plugin, Claude declines in one line and saves as new. On Path B, which adapts a different part's model into an internal estimating model, the prior model is never overwritten, edited in place or saved.

The geometry estimate, the per-line output of step 7, records both documents. Its origin is:

```
origin: adapted_from_prior
```

The field `base_model_ref` holds the prior model and its version, and `document_ref` holds the new document. An estimator reading the estimate at Gate 3, where it is confirmed or corrected, can tell which model the work started from and where the adapted geometry lives.